**`endUserAttribution` in Claude Desktop on 3P**

`endUserAttribution` ("End-user attribution") is a boolean managed-configuration key available since version 1.25927.0. It does three things with the signed-in user's identity: displays it in the app, adds it to Claude's system prompt, and sends it to the organization's OpenTelemetry collector as `enduser.id`. The identity is taken from the user's sign-in, and the OS login name is used when sign-in supplies none. A static `enduser.id` in `otlpResourceAttributes` takes priority in telemetry.